# Questions and Answers on Agent Skill Frontmatter

Every Agent Skill on Claude Platform has a `SKILL.md` file that opens with YAML frontmatter, a metadata block with two required fields: `name` and `description`. These questions come up when authors fill them in.

**Which characters can `name` contain?**
Only lowercase letters, numbers and hyphens are allowed, up to 64 characters. `Testing_Code` breaks the rule, and `testing-code` follows it.

**Is there a suggested grammatical form?**
Consider the gerund form, a verb plus -ing, because it clearly describes the activity or capability on offer. `managing-databases`, `writing-documentation`, `processing-pdfs` and `analyzing-spreadsheets` all take this form.

**Can I call my Skill `claude-tools`?**
No. The words `claude` and `anthropic` are reserved, which also rules out `anthropic-helper`. Dropping the prefix does not solve the problem, since `tools`, `helper` and `utils` are vague names to avoid. Overly generic names such as `data`, `files` and `documents` should be avoided too.

**What job does `description` do?**
It makes discovery possible, meaning that it lets Claude find the Skill when a request calls for it. A good one is specific, includes key terms, and says two things: what the Skill does, and which triggers or contexts call for it.

**May the description sound friendly, as in "I can help you process Excel files"?**
No. Always write it in third person. The text is injected into the system prompt, where an inconsistent point of view can cause discovery problems. Addressing the reader with "You can use this to process Excel files" should be avoided for the same reason. "Processes Excel files and generates reports" is the right form.